**Q: My Android app hosts embedded Zoom meetings. How do I find out whether Zoom's AI assistant is on and what it can do?**

A: The assistant is Zoom AI Companion, and the class you need is `InMeetingAICompanionController`. The AI Companion Integration guide in the partner-built Zoom plugin for Claude (anthropics/knowledge-work-plugins) says to use it in Zoom's native Meeting SDKs (Android, iOS and Desktop) to control AI Companion features in embedded meetings. On Android you obtain it through the in-meeting service. Then `isAICompanionEnabled()` returns a boolean, and `getAvailableFeatures()` returns an `AICompanionFeature[]`:

```java
InMeetingAICompanionController aiController =
    ZoomSDK.getInstance().getInMeetingService().getInMeetingAICompanionController();

boolean isEnabled = aiController.isAICompanionEnabled();
AICompanionFeature[] features = aiController.getAvailableFeatures();
// Features: QUERY, SMART_SUMMARY, SMART_RECORDING
```